**0, 1 or 2 tries at a fix**

The number of tries the Claude Security plugin for Claude Code made at fixing a finding is recorded as 0, 1 or 2. Two means the finding's unit went through the revision round. One means a generator was dispatched without that round. Zero is reserved for a single case, a declined unit whose workspace could not be opened. The count is stored as `attempts` in `patches.json`, and units marked `skipped_stale` have any value there disregarded.